**Q: My test script calls Claude fine. For a real web app, I'm guessing I have to switch to some different kind of call?**

No switch is needed. A product uses the same Claude API `messages.create` call as the script, wrapped in a route handler, the server code that answers requests to an endpoint.

Take a summarize endpoint for meetings. The handler would:

1. Pull the meeting transcript out of the database.
2. Send it to Claude through `messages.create`, with a system prompt such as "extract insights and risks."
3. Save the result back on the database row.
4. Return it to the UI.

The request keeps its shape, with `model`, `max_tokens`, `system` and `messages`. What the product adds is the database and routing code around it.